**Deleting a memory entry in Claude Tag**

Deleting a memory entry in Claude Tag removes that entry from what Claude reads and from the memory files view. An Owner can delete entries from a scope's memory files, where a scope is a workspace or channel with its settings, or someone in the Slack channel can tell Claude to forget an entry. Claude keeps responding afterward. Earlier versions of the scope's memory remain stored with the scope until the scope's data is deleted.